A developer with a long train commute wished the ride could count as working time: a briefing ready on arrival, a code change tested, and his hobby print job still on track at home.

Anthropic said that pairing computer use, which lets Claude point, click and navigate on screen, with Dispatch, which let users assign Claude tasks from a phone, allowed Claude to use the computer on the user's behalf while they were away. It gave three examples. Claude could create a morning briefing while the user was on the train. It could make changes in the user's IDE, run tests and put up a PR. It could also keep a 3D printing project moving according to the initial plan. Anthropic's update of December 11, 2026 says Dispatch in Claude Cowork is now retired.